**Which tools can make HTTPS connections from a sandboxed Windows process**

A sandboxed Windows command can still complete HTTPS connections if it carries its own TLS implementation, and it then finds its trust roots through environment variables. Go, Java, Python and Node programs qualify, as does an OpenSSL build of `curl` from msys2 or Git for Windows. Git for Windows also works, because the injected git config steers it to OpenSSL:

```
http.sslBackend=openssl
```

That injection is done by the Windows (alpha) sandbox of Anthropic Sandbox Runtime (srt), inside which tools depending on the system's Schannel stack fail.